**Which flag switches thinking off in Claude Opus 5.6? My classifier just needs short labels.**

There isn't one. Claude Opus 5.6 always thinks, and you can't disable it. In a Messages API request, you either omit `thinking` or set its type to `"adaptive"`, and adaptive thinking is on in both cases. A request that breaks this rule can return a 400 error.

This is a change for code coming from Claude Opus 5, Claude Opus 4.8, 4.7, 4.6, 4.5 or 4.1, or Claude Sonnet 5. For a light task such as labeling, the control you have on Claude Opus 5.6 is the effort level: lower it to get less thinking.